For a trivia app's question checker, outside lookups are unwanted: answers should be compared with the question bank that the team keeps in GitHub. The Go developer's first draft removed the entire standard tool collection to be safe, which dropped more than she intended.

Claude Managed Agents can disable web search individually. In the Go SDK it takes one `Configs` entry on the agent toolset, with the `OfWebSearch` variant and `Enabled: anthropic.Bool(false)`. The SDK's GitHub MCP example switches off web search and web fetch alike while the toolset stays in `Tools`:

```go
{
    OfAgentToolset20260401: &anthropic.BetaManagedAgentsAgentToolset20260401Params{
        Configs: []anthropic.BetaManagedAgentsAgentToolConfigParamsUnion{
            {OfWebFetch: &anthropic.BetaManagedAgentsWebFetchToolConfigParams{Enabled: anthropic.Bool(false)}},
            {OfWebSearch: &anthropic.BetaManagedAgentsWebSearchToolConfigParams{Enabled: anthropic.Bool(false)}},
        },
    },
},
```

She restores the toolset in this form in her `client.Beta.Agents.New` call, beside the `OfMCPToolset` entry that exposes the tools of GitHub's MCP server.